Every Monday, Sam, a growth marketer at a language-learning app, spends the early morning asking Claude for the same channel numbers. At the end of each month he does it again for the campaign report. A calendar reminder is his only system.

Scheduled tasks in Claude fit work that repeats on a regular rhythm, such as a weekly channel readout or a monthly campaign report. Sam describes the task and how often it should run, reviews what Claude proposes, and clicks Schedule.

He still has to check the numbers against the reports before he presents them. Asking Claude to label each number with the report it came from gives him something to check against. Scheduled tasks also have their own approval mode, and a new one may be set to act without asking, so Sam opens the task after creating it and checks its mode.